An unverified organization that asks for "mythos" on the Claude API should be given `claude-fable-5-2` (Claude Fable 5.2), since the Mythos 5.2 model is open to verified organizations only. For a verified organization, the same word, or the fuller name "mythos 5.2", leads to Claude Mythos 5.2, whose exact model ID is `claude-mythos-5-2`.